# Meeting minutes: platform review of the Claude 5.2 upgrades (example)

**Item 1: Claude Mythos 5.2 eligibility.** The security tooling group asked to leave Claude Mythos 5.1. The chair noted that Claude Mythos 5.2, the counterpart to Claude Fable 5.2, is limited to organizations verified through Anthropic's verification programs, the Cyber Verification Program being one. *Action:* confirm that the organization has access to Claude Mythos 5.2. No one sets `claude-mythos-5-2` until then.

**Item 2: Claude Mythos 5.2 pricing.** Finance read out the rates per million tokens. Input falls from $10 USD on Claude Mythos 5.1 to $8 USD, output from $50 USD to $40 USD, and prompt cache reads from $0.25 USD to $0.20 USD. The spreadsheet used a single cache read price for all models, which is wrong because that price varies by model. *Action:* add a per-model column.

**Item 3: coding agent on Claude Fable 5.2.** The developer tools group runs its agent at `max`, one of five effort levels (effort sets how deeply the model thinks). Anthropic observed Claude Fable 5.2, in an agentic coding product at higher levels such as `xhigh` and `max`, launching subagents to check its own work; Claude Fable 5.1 did not on the same tasks. Subagents can be a large share of session cost. *Action:* measure whole-session cost before forecasting.

**Item 4: short-reply endpoint on Claude Fable 5.2.** Some test requests reached `max_tokens` before producing text, because thinking tokens count toward that limit. Two remedies exist: increase `max_tokens` to give thinking room, or drop to a lower effort level. *Action:* trial both and report quality and latency.